Lucia teaches a night course in backend development, and a student asks what kinds of abilities can be attached to an AI assistant hosted through AWS, and what the response will look like afterwards.

Her answer comes from the beta Claude Managed Agents API for Amazon Bedrock. An agent has a tools array, and each entry belongs to the union type `BetaManagedAgentsBedrockAgentToolParams`, which allows four kinds of configuration:

- the agent toolset, `BetaManagedAgentsAgentToolset20260401Params`
- an MCP toolset, `BetaManagedAgentsMCPToolsetParams`
- a custom tool, `BetaManagedAgentsCustomToolParams`
- the memory toolset, `BetaManagedAgentsMemoryToolset20261030Params`

Responses use the matching union `BetaManagedAgentsBedrockAgentTool`. Its members have the same names without the `Params` suffix: `BetaManagedAgentsAgentToolset20260401`, `BetaManagedAgentsMCPToolset`, `BetaManagedAgentsCustomTool` and `BetaManagedAgentsMemoryToolset20261030`. The student's code should expect any of those four when it reads an agent's tools.